Someone building a language-tutoring chat on the Claude API asks Claude Code to make replies arrive sooner and says nothing about money. He half expects that every option with a price tag will be hidden from him.

In the `/claude-api latency-optimize` workflow, an unanswered cost question defaults to no extra cost: total cost per task stays at or below today's. Paid latency levers, such as fast mode, pre-warming or a longer cache duration, are not dropped under that default. They are still described with their price and labeled "above your cost limit". Because he never set the limit himself, the label also says that it is the default.

The limit applies to the total per task, so a paid lever may still be tried when paired with savings, such as fewer output tokens. Relaxing the limit is his decision, and the workflow never does it on its own.